A museum's catalog assistant reaches two systems: the collections database and the file store that holds scanned images. Its operations are called `fetch` and `lookup`, and even the developer who wrote them has to check which one goes where. More operations are planned.

These are custom tools in Claude Managed Agents (beta, header `managed-agents-2026-04-01`), operations that the museum defines and its application runs. When such tools span multiple services or resources, the recommended practice is namespacing: start each name with the resource that it touches. The database lookup becomes `db_query`, and the image fetch becomes `storage_read`.

With the resource in the name, Claude's choice of tool stays unambiguous as the library grows. Two prefixes can't be chosen for new custom tools, `mcp__` and `ant__`; a request that uses either returns a 400 error.